**Our Vault admin handed me a role ID and a `secret_id`. Which goes where for self-hosted Claude Managed Agents?**

Those belong to HashiCorp Vault's AppRole login, and the server takes them in different forms. The role ID is a value in `secret_store.approle.role_id` (`CMA_SECRET_STORE__APPROLE__ROLE_ID`). The `secret_id` goes into a file, and `secret_store.approle.secret_id_file` holds that file's path. Both settings are required with `approle`.

```yaml
secret_store:
  type: hashicorp_vault
  prefix: agents/
  address: https://vault.example.com
  approle:
    role_id: your-role-id
    secret_id_file: /etc/cma/approle-secret-id
```

Ask your admin where Vault mounts the AppRole method. `secret_store.approle.mount_path` defaults to `approle`, so set it only for a different path. AppRole must be the only login method configured, without `token_file` or `kubernetes`.